Once a proposal has gone out, the priorities among the remaining grants need another look. On Claude.ai, the user handles this by telling Claude what happened, for example that the R03 was submitted the day before, and asking for an updated picture. The submitted grant shifts to in-progress status and the other dots take new ranks. The update depends on the user reporting the change, after which Claude redraws the grant options chart.